Priyanka maintains an agent for a marketing agency on the Claude API. The agency has many house procedures, covering press releases, campaign briefs, social calendars and more. She worries that giving the agent all of them will fill its context with instructions that most requests never need.

Packaging each procedure as a Skill on the Claude Platform avoids that. A Skill is a folder of instructions, scripts and resources centered on a `SKILL.md` file, and Skills load progressively. At startup, just the name and description of each Skill enter the context. The full Skill is loaded only once the agent decides that it is relevant, so a press release request does not have to carry the whole campaign brief procedure. Context stays lean even with many Skills available. Priyanka attaches them to `messages.create` calls, which on the API must have the code execution tool enabled.